# How to add a telemetry destination in the Claude Console

OpenTelemetry spans from the Claude SDK end at the network boundary. Model runs, server tools, context compactions and Managed Agents turns happen inside the Claude API, which exports its own spans to a *destination*: an OTLP/HTTP endpoint plus headers registered for your organization. The feature is in beta and covers the Claude API only. No code changes are needed, and every client in the organization is covered, whether or not it uses an SDK. An organization can register up to 10 destinations.

Only an organization admin can perform these steps.

1. In the Console, open **Settings > Telemetry destinations** and choose **Add destination**.
2. Pick your provider, or **Custom**.
3. Under **OTLP endpoint URL**, enter the HTTPS base URL of your backend's OTLP/HTTP endpoint. It must use port 443 and a hostname rather than an IP, must not redirect, and must not have `/v1/traces` appended. Delivery goes only to public HTTPS hosts, which keeps a destination from pointing at internal infrastructure.
4. Put your backend's auth header in **Request headers**. The values become write-only once saved.
5. Choose a **Content mode**, either Metadata only or Full content. This setting and the SDK's `traces.content_mode` are independent, so decide each one deliberately.
6. Scope **Workspaces** to All, selected, or all except.
7. Optionally set **Maximum content size**. Left empty, it allows up to 8 MiB per span; a lower value suits backends with small field limits.

After saving, wait for the first span. The destination is marked Healthy within about a minute of it. Spans arrive as gzip-compressed OTLP/HTTP protobuf and are delivered at least once, so deduplicate on trace ID plus span ID. A destination that redirects, resolves to a private IP, or fails for 24 hours straight is disabled by the API.